Ten times the weekly usage of Claude Pro is the capacity that comes with the Ultra plan, Anthropic's paid Claude subscription for individuals that was formerly called Max 20x. That capacity is governed by a weekly limit covering all models. Fable has its own weekly limit on Ultra, separate from the all-models one.